Marta runs IT for a logistics company on Claude Enterprise. A colleague's ticket contains only an identifier for one of the company's Claude plugins, and she wants her script to pull up the record behind it.

The Get Plugin endpoint of the Claude Plugins API does this. A request to `GET /v1/organizations/plugins/{plugin_id}` retrieves one Plugin by its ID and returns it as a `BetaPlugin` object.

```bash
curl https://api.anthropic.com/v1/organizations/plugins/$PLUGIN_ID \
    -H 'anthropic-version: 2026-10-21' \
    -H "Authorization: Bearer $ANTHROPIC_API_KEY"
```

Marta sets `PLUGIN_ID` to the identifier from the ticket and authenticates with an Admin API key that has the `read:plugins` scope. The Plugins API is for Claude Enterprise organizations only. Claude Platform (Claude Console) organizations and organizations with HIPAA readiness enabled cannot use it.